Priya maintains a Claude Code mod whose timer checks her pull request's status once a minute. Today it only updates a line under the prompt, so when a check fails she types "look at the failing check" by hand. She wants Claude to start on it without her.

The Claude Code mods API handles this with `$.prompt.submit`. A background job that finds something needing Claude's attention submits a prompt, and that prompt starts a turn:

```javascript
$.prompt.submit({ text: 'A pull request check failed. Investigate it.' })
```

By default, Claude reads the text after a sentence naming the mod as its sender. If Priya prefers that the message arrive as her own words, she adds `asUser: true`, which leaves that sentence out:

```javascript
$.prompt.submit({ text: 'Investigate the failing check.', asUser: true })
```

The call waits for the session to be idle before the new turn begins.